**A six-stage path from planning to benchmarking**

Planning comes first, under the title "Lay the groundwork". Context follows in "Give AI the context and goals it needs", and habits in "Build good habits for working with AI". Delegation is taught in "Learn to work agentically", current limits are explored in "Find the edge of Claude's evolving capabilities", and measurement closes the sequence with "Set benchmarks for the progress that matters to you". These six sections make up the Claude Academy course AI Fluency for Scientists (beta).